**Using the AWS CLI in a sandbox that has no AWS keys**

Inside Claude Tag's cloud sandbox, the AWS CLI and AWS SDKs have only placeholder values to sign with, since real AWS credentials aren't kept there. Their calls can still authenticate: on the way out, the placeholder signature is removed and a new one is made with the credential stored in the connector. Plain `curl` is an option for Claude as well. The component that swaps the signature is Agent Proxy, acting for an **AWS SigV4** custom connector.